# Repeated artifact publishes in Claude Code

An artifact that Claude publishes from Claude Code can be changed from more than one place. An editor of the artifact may publish a version, and so may another of your own sessions. When Claude publishes to an artifact that already has a newer version, Claude Code turns that publish away.

If Claude then repeats the publish, Claude Code can stop the repeat and show a red line under the Artifact call. The line has four forms:

```text
Not published: Claude sent the same content again after a newer version of the artifact turned it away. Claude needs to work from that newer version first.
Not published: Claude sent the same content again after a newer version of the artifact turned it away. The artifact hasn't changed since, so publishing it once more should go through.
Not published: Claude sent its changes again over the same file after a newer version of the artifact turned them away. Claude needs to work from that newer version first.
Not published: Claude sent its changes again over the same file after a newer version of the artifact turned them away. The artifact hasn't changed since, so publishing once more should go through.
```

All four forms report the same state: the artifact wasn't updated, and nothing was written to the file Claude publishes from. You have to step in only if Claude stops without publishing.

The ending of the line determines the next step. After `Claude needs to work from that newer version first`, a stopped Claude should be asked to fetch the artifact's current version, merge its changes into it, and publish again. After `should go through`, it is enough to ask Claude to publish again.